**Q: I keep getting confused about the order of calls when starting a full-page Zoom meeting in the browser. What has to happen before what?**

The Client View quick start in the Zoom plugin's zoom-meeting-sdk-web skill runs five steps for the Zoom Meeting SDK for Web. Check browser compatibility, preload WebAssembly for faster initialization, load the language files, initialize the SDK, and join the meeting in init's success callback. Language loading must complete before init, so `ZoomMtg.init()` goes inside `ZoomMtg.i18n.onLoad()`.

```javascript
ZoomMtg.checkSystemRequirements();   // 1
ZoomMtg.preLoadWasm();               // 2
ZoomMtg.prepareWebSDK();
ZoomMtg.i18n.load('en-US');          // 3
ZoomMtg.i18n.onLoad(() => {
  ZoomMtg.init({                     // 4
    leaveUrl: 'https://yoursite.com/meeting-ended',
    success: () => {
      ZoomMtg.join({                 // 5
        signature: signature,
        meetingNumber: '1234567890',
        userName: 'User Name',
        passWord: 'meeting-password',
        success: (res) => console.log('Joined meeting:', res),
        error: (err) => console.error('Join error:', err)
      });
    },
    error: (err) => console.error('Init error:', err)
  });
});
```